"Just pick the widest option so it works," suggests a developer at a comic-book subscription service. His administrator is allowing the Claude Console app for Claude Models on Google Cloud (Anthropic managed) in the Google Admin console and has reached **Access to Google data**.

The widest option is **Trusted**, and it is the last resort. It lets the app access all Google services, restricted and unrestricted alike. The Claude Console requests only `openid`, `email` and `https://www.googleapis.com/auth/claude.api`, but **Trusted** doesn't hold it to those scopes. It should be chosen only when neither of the other two options can be used.

**Limited** lets the app access unrestricted Google services only, and it suits an organization that doesn't restrict any Google services. **Specific Google data** lets the app request just the scopes the administrator specifies. This company restricts no Google services, so the administrator chooses **Limited**.